**Q: I was browsing the anthropics/claude-plugins-community repository on GitHub and saw something called testdino-health. What is it for?**

testdino-health is a skill in the TestDino plugin in that repository. TestDino's plugins connect Playwright, CI/CD and AI coding agents to test data through the TestDino MCP server, and this skill covers connection and access checks. It applies when a user wants to check whether TestDino is connected, validate that their PAT is working, discover which organizations and projects are available, or find the right `projectId`, the identifier used in project-specific requests. In each of those cases the skill has Claude use TestDino's `health` tool first. A request such as "is TestDino connected, and which projects can I see?" falls within its scope.